Can an agent's tool-calling request to Claude be moved into a batch unchanged? Often it can, because batches support most Messages API features, tools, vision and caching among them. The answer turns to no when the request includes the wait tool or sends a `tool_result` that sets `status`. Those two are what the Claude API calls async tools, and they are unavailable in the Message Batches API (`POST /v1/messages/batches`), the endpoint for running Messages API requests asynchronously.